Reading her debugging log, a computer science student notices that some lines show "n/a" where she expected the name of the tool Claude Code used. She wonders whether something broke. Her log comes from `log-wrapper.sh`, the example script in Anthropic's December 2025 article on configuring Claude Code hooks, which are shell commands that run on session events and receive JSON via stdin. The script stores that JSON in `INPUT` and extracts two fields with jq:

```bash
TOOL=$(echo "$INPUT" |
 jq -r '.tool_name // "n/a"')
EVENT=$(echo "$INPUT" | jq -r '.hook_event_name // "n/a"')
```

The `// "n/a"` part supplies a fallback, so a missing field is logged as "n/a". The article lists `hook_event_name` among the common fields hooks receive, while `tool_name` is an additional field for tool-related hooks. An "n/a" in the tool position therefore fits an event that involves no tool.